Why did a property listing that reads well get a low grade? The builder of a real-estate listing writer on the Claude API keeps asking this, because the results page from its hillclimb (rounds of changes scored on an eval) shows grades with no explanation.

Under Claude Platform's hillclimb workflow, an extra results page, meaning a static HTML page beyond `report.html`, places the grader's reasoning beside any grade it shows. Test-split cases are the exception. They form the held-out set, which the session proposing changes must not see, so their judge explanation is linked as a file and never quoted or embedded. The build script therefore branches on the split, which it reads from `_state.json`: it prints the escaped reasoning for other cases and writes only a link for test cases.